**Preamble-skipping prefills and what replaces them**

The prefill `Here is the requested summary:\n` is a typical partial assistant message that developers supplied to skip introductory text. Claude 4.6 and later models and Claude Mythos Preview return a 400 error for a prefilled last assistant turn. A direct system prompt instruction does the job now:

```text
Respond directly without preamble. Do not start with phrases like 'Here is...', 'Based on...', etc.
```

Three other options exist: having Claude output within XML tags, using structured outputs, or using tool calling. Post-processing can strip the occasional preamble that still appears.